**Q: Who is Intuned, and what was their verdict on Claude 3 Haiku with tools?**

Intuned is a browser automation platform that used Claude to power data extraction within its cloud platform. Anthropic featured it in the May 30, 2024 announcement of tool use, the feature that lets Claude interact with external tools and APIs. Co-Founder Faisal Ilaiwi said of Claude 3 Haiku with tool use: "After accessing the model and running our benchmarks on it, we realized the quality, speed, and price combination is unmatched." That judgment is Intuned's own, based on its benchmarks. Ilaiwi added that Haiku was helping Intuned scale its customers' data extraction tasks.